**Staged messages**

Staged messages in the SDK thread helper for message threads (beta) come from two places: those given when the helper was created, and those added without sending.

- Python: `thread.append(...)`
- C#, Go: `thread.Append(...)`
- PHP: `$thread->append(...)`

A response with `stop_reason: "refusal"` doesn't clear them. The next turn includes them in its create request, along with the conversation from before the refused turn. Send a rephrased message at that point. When a staged message was itself the cause of the refusal, begin a new thread from the helper's params and leave that message out.